Commuters using a transit company's help screens often walk off to catch a train while `claude-sonnet-5-6` is still answering. The company's services, written in five languages, stop reading at that point and need the chat ready when the rider returns with a follow-up.

These chats use message threads, a beta feature (header `message-threads-2026-08-12`) that stores the conversation server-side. The SDK helper records a response only when the stream reaches `message_stop`. Code that stops sooner must end the stream so the thread is free for its next turn. The step depends on the language:

| SDK | How to end the stream early |
| --- | --- |
| Go | Call `Close` |
| Java | Call `close()` |
| PHP | Call `close()` |
| Ruby | Call `close()` |
| C# | Dispose of the enumerator |

C# code that reads with `await foreach` needs nothing extra, because leaving that loop disposes of the enumerator.